# Choosing how to change a federation rule's workspaces

In the Claude API, a federation rule (`BetaFederationRule`) binds an external OIDC identity to Anthropic. It checks its match conditions and mints an OAuth access token for its target. Each token is scoped to one workspace where the rule is enabled, and if there are several, the caller names the workspace at exchange time. The beta Update Federation Rule endpoint, `POST /v1/organizations/federation_rules/{federation_rule_id}`, offers two body parameters for workspace enablement, and a sub-resource handles the remaining case.

**The rule serves one workspace and should serve a different one.** Send `workspace_id`. The new value replaces the existing single enablement, and the earlier workspace is removed.

**The rule is already enabled for more than one workspace.** `workspace_id` is rejected with 400 in this state. Use the `/federation_rules/{federation_rule_id}/workspaces` sub-resource.

**The rule should work across the whole organization.** Set `applies_to_all_workspaces` to true. This covers every current workspace and also those created later, so consider whether future workspaces should accept this identity.

**The rule should stop applying everywhere.** Set `applies_to_all_workspaces` to `false`. The API refuses this with 400 when no workspace would remain enabled. A rule that has only a legacy `workspace_id` binding continues to mint tokens.

Membership of the target service account also depends on the method. With `workspace_ids` or `applies_to_all_workspaces`, the service account must belong to the workspace for which the token is minted, with membership of the default workspace being implicit. Enabling a rule everywhere therefore does not remove the need for membership in each workspace the caller selects. Rules with nothing but the legacy `workspace_id` binding skip this check.